Unified Mode is a Zoom RTMS connection mode in which one media WebSocket carries all media types, alongside the signaling WebSocket used for control. The Zoom plugin's RTMS reference in anthropics/knowledge-work-plugins suggests it in two situations: real-time audio+video muxing where sync matters, and small projects that want a simpler implementation. It is the alternative to Split Mode, which gives each media type its own connection and is the mode the plugin recommends.